The product descriptions on Mei's online furniture shop come from a script that asks Claude to extract dimensions, classify the style and write marketing copy all at once. Some results contain mistakes, and she wants more of them to come out right without checking each one.

Mei can restructure the script as a workflow, a predefined series of calls to Claude in which a big task is broken into smaller, more specific subtasks. One benefit of this pattern is that Claude can focus on one subtask at a time, which generally leads to higher accuracy. She makes extraction the first call, classification the second and copywriting the third. The word "generally" matters, since the gain in accuracy is the usual outcome and not a guarantee, and the workflow stays dedicated to this specific type of task.